**Q: I'm guessing the valuation write-up is what Anthropic's initiating-coverage skill flags as critical in its word-count table. Is that correct?**

No. In the word-count table for Task 5 (Report Assembly) of the initiating-coverage skill, from the equity-research plugin in anthropics/financial-services, only two report sections are marked critical. Projection Assumptions has a minimum of 2,000 words and a target of 3,000. Scenario Analysis has a minimum of 1,500 words and a target of 2,000. Both carry a "⭐ YES" in the "Critical?" column.

Valuation Methodology appears in the same table with a minimum of 800 words and a target of 1,200, but it has no critical mark. The two critical sections are also the ones with the largest word counts in the table.